Before the charts for an equity research report move on to Task 5, Anthropic's initiating-coverage skill (equity-research plugin, financial-services repository) tests three things: the presence of the mandatory PNG files, the total number of `chart_*.png` files against a 25–35 target, and file size. Step 6 of Task 4, the Quality Check, does this with the Python function `verify_charts()`. The four files that it looks for with `os.path.exists` are:

```python
mandatory_charts = [
    'chart_03_revenue_by_product_stacked_area.png',
    'chart_04_revenue_by_geography_stacked_bar.png',
    'chart_28_dcf_sensitivity_heatmap.png',
    'chart_32_valuation_football_field.png'
]
```